**`pause_turn` and `tool_use`: the stop reasons that continue an advisor loop**

`pause_turn` and `tool_use` are the only `stop_reason` values that keep Anthropic's Python agent loop for the beta advisor tool running. After appending the assistant content, the loop re-sends on `pause_turn` so the API can complete the pending server tool, and runs your client tools on `tool_use`. Other values end it, and `MAX_TURNS = 10` caps the iterations.

```python
messages.append({"role": "assistant", "content": response.content})
if response.stop_reason == "pause_turn":
    continue
if response.stop_reason != "tool_use":
    break  # end_turn, or a stop such as max_tokens that needs handling
```